Missing tools from a project MCP server in Claude Code don't always point to a broken configuration. The server may be added correctly and simply be waiting on your decision: either you never accepted it, or you turned it down when you were asked. In both cases the tools don't appear, and the fix is to approve the server.